**Which Claude models were added to the Claude API in October and November 2024, and in what order?**

An upgraded Claude Sonnet 3.5 came first, becoming available on the Claude API on October 22, 2024. It was an upgrade of the existing Claude Sonnet 3.5, which explains why material from that period calls it the "new" Claude Sonnet 3.5.

Claude Haiku 3.5 followed on November 4, 2024. It launched on the Claude API as a text-only model. Vision support, which enabled Claude Haiku 3.5 to analyze images, was added later, on February 24, 2025.